`examples/managed-agents/coding-agent/backend-conventions/CHECKLIST.md` is a sample pull request (PR) checklist in Anthropic's terraform-provider-anthropic GitHub repository. It belongs to the `coding-agent` example for Claude Managed Agents, a configuration that creates an agent with MCP servers, a vault, a skill, a memory store, and a custom tool. The file holds three numbered items: lint and tests pass locally, new behaviour comes with a test that fails without the change, and the PR description explains the reason for the change.

```markdown
# PR checklist
1. `pnpm lint && pnpm test` is green locally.
2. New behaviour has a test that fails without the change.
3. The PR description says why, not just what.
```